Anything, the app-building startup profiled in an Anthropic case study, relied on models that were prone to outages before it adopted Claude. The team built multi-stage code generation pipelines that called separate agents to produce code and then spliced it in manually. It also used RAG (retrieval-augmented generation) pipelines to locate relevant code and package documentation. This left little room to focus on the product itself. Single-page applications were achievable, but production-quality products with databases, integrations and mobile deployment were a different problem entirely.